**ZDR or HIPAA: which one does computer use get?**

*I figured a tool would be eligible for one or the other.*

Both. Claude's computer use tool is eligible for zero data retention (ZDR) and for HIPAA readiness. The ZDR eligibility carries a caveat: restrictions apply to Covered Models. The status covers `/v1/messages` requests that use the `computer` toolset or tool.

Computer use is a client-side tool, meaning your application runs each action. Screenshots and files from a session are captured and stored in your own environment, not by Anthropic. Anthropic still processes the screenshot images and action requests in real time as part of the API call, and retention for those requests follows the API's data retention terms.